**Q: My Managed Agents event loop runs every custom tool call it sees and posts the output. Is that enough?**

It skips a required check. Custom tools in Claude Managed Agents run in your application, so your client has to honor the permission decision. Read `evaluated_permission` on each `agent.custom_tool_use` event and act on its value:

- If it is `allow`, run the tool and send a `user.custom_tool_result`.
- If it is `ask`, send a `user.tool_confirmation` with your decision. Run the tool only after you have approved the call, and then send its result.
- If the call was denied, don't run the tool, and don't send any result for that call.

A loop that executes everything it receives will run calls that were denied or are still waiting for approval.